**`allowed-tools` for injected commands in Claude Code skills**

The `allowed-tools` frontmatter field pre-approves commands that a Claude Code skill injects with `` !`<command>` ``. It matters outside auto mode, where any permission result other than allow aborts the invocation.

```yaml
---
name: pr-summary
description: Summarize changes in a pull request
allowed-tools: Bash(gh *)
---
```

The field rescues a command that no rule matches, within limits. Among them: a command matched by a deny or ask rule still aborts, and the field doesn't apply when only managed permission rules apply. In that case `/status` lists the skill under `allowed-tools ignored this session`.